**The `order_by` parameter of List User Profiles**

`order_by` chooses the field that the Claude API sorts on when `GET /v1/user_profiles` lists user profiles. It takes one of two values. `created_at`, the default, sorts by the time each profile was created. `name` sorts by the profile's name and disregards the case of ASCII letters. With `name`, profiles that have no name are placed last whether the sort is ascending or descending.

```http
GET /v1/user_profiles?order_by=name
```